To try things quickly, Connor, a junior web developer, set a short, memorable password for the server that lets a browser chat reach his agents. The server would not start.

The Streamable HTTP version of Anthropic's MCP server quickstart for Claude Managed Agents (`managed-agents/mcp-server-typescript`), the version claude.ai connects to, refuses to start without a bearer token of at least 32 characters in `MANAGED_AGENTS_MCP_TOKEN`. A bearer token is the secret a client presents to be let in. The quickstart generates one like this:

```bash
echo "MANAGED_AGENTS_MCP_TOKEN=$(openssl rand -hex 32)" >> .env
```

Connor should keep the value, since he enters it when adding the connector in claude.ai. The token carries real reach: without an `ALLOWED_AGENT_IDS` allowlist, a caller can get to every agent and every session in the workspace.